A solo practitioner represents a photographer whose images were reposted without permission. On the same day, another client forwards a letter demanding that he stop using a logo. She has to act as the sender in one matter and the recipient in the other.

Anthropic's Claude for Legal repository includes an ip-legal plugin whose commands work in both directions. `/ip-legal:cease-desist` either drafts a cease-and-desist (C&D) letter or triages one that was received, so it suits the logo letter. `/ip-legal:takedown` covers three tasks: a DMCA notice, response triage, or a §512(g) counter-notice. For the photographer she could use it to prepare the notice, or use `/ip-legal:cease-desist` to draft a letter.

Claude for Legal plugins are built with explicit gates before anything is filed, sent or relied on. Each output is a draft, and she reviews it and takes professional responsibility for what goes out.